"If I close this chat, where does the drawing go?" Priya, who teaches a networking course, had just used Claude to revise a diagram of a classroom network, working through the Eraser listing from the Claude marketplace. She planned to open the diagram again next week while preparing her lecture, and she didn't want to dig through old conversations to find it.

The Eraser listing, which lets users generate, create, read and update diagrams, documents and files in their Eraser workspace from Claude, answers her question in one sentence: "All changes are saved to your Eraser account and accessible from the app."

By the listing's account, then, the revised diagram is stored in Priya's own Eraser account. Next week she can open the Eraser app and find the changes she made through Claude there.